**Top-level fields of the session returned by Archive Session**

Archive Session (`POST /v1/sessions/{session_id}/archive`, Claude API Managed Agents beta) responds with a session object. Its example has these top-level fields: `id`, `agent`, `archived_at`, `async_tools`, `budget`, `created_at`, `environment_id`, `metadata`, `outcome_evaluations`, `resources`, `stats`, `status`, `title`, `type`, `updated_at`, `usage`, `vault_ids` and `deployment_id`. Three of them show prefixed identifiers: the session `id` starts with `sesn_`, `environment_id` starts with `env_`, and the entry in `vault_ids` starts with `vlt_`.